**Workflow automation agent, third-party loop I can't modify. Shortest fix for Claude Fable 5.2 going quiet?**

One sentence in the system prompt:

```text
Every few tool calls, give the user a one-line update on where things stand.
```

This is the fallback for cases where your harness can't append a reminder after silent steps, or where the platform has no mid-conversation system messages. On workflow automation tasks in Anthropic's testing, it cut most of the long silent stretches from Claude Fable 5.2. Add it for new conversations only, because a stored conversation resumed with a changed `system` value can fail with a 400 error.